**Q: What goes in `_meta` on a request in MCP 2026-07-28? I'm hand-writing a client and want the exact keys.**

In Model Context Protocol (MCP) version 2026-07-28, every request carries the protocol version and the client's capabilities in `_meta`, which sits inside `params`. A request such as `prompts/get` has these three keys:

```json
"_meta": {
  "io.modelcontextprotocol/protocolVersion": "2026-07-28",
  "io.modelcontextprotocol/clientInfo": {
    "name": "example-client",
    "version": "1.0.0"
  },
  "io.modelcontextprotocol/clientCapabilities": { "elicitation": {} }
}
```

The first key states the protocol version. The second identifies your client with an object holding `name` and `version`. The third lists the client's capabilities, and here that is `elicitation`, the mechanism a server uses to ask the user something, such as confirming a booking.